Level 1 metadata is the part of an Agent Skill on Claude Platform that Claude always loads at startup. It consists of two fields, `name` and `description`, taken from the Skill's YAML frontmatter, and it costs roughly 100 tokens per Skill. A Skill is a directory of instructions and optional resources, and until it is triggered these two fields are all of it that occupies context.

```yaml
---
name: pdf-processing
description: Extract text and tables from PDF files, fill forms, merge documents. Use when working with PDF files or when the user mentions PDFs, forms, or document extraction.
---
```